Raising the timeout for the third time changed nothing. A film festival's Ruby script sends Claude every synopsis in one bulk submission, checks once a minute whether the work is done, and always gets killed while still waiting. Its test reads `processing_status == "ended"`.

That comparison can never be true. For Message Batches, the Claude Ruby SDK returns statuses as Symbols, so a finished batch reports `:ended`, which doesn't match the string `"ended"`. The loop works once the comparison uses the Symbol:

```ruby
sleep 60 until client.messages.batches.retrieve(batch.id).processing_status == :ended
```

Result types follow the same rule. When the script later reads entries through `results_streaming`, it has to test `result.type` against `:succeeded`, `:errored`, `:canceled` or `:expired`. A wait can also be long for honest reasons, because a batch can take up to 24 hours.